**One of my Claude Code mod's hooks isn't firing, and I suspect another plugin. Doesn't `claude plugin validate` tell me where my hooks will run?**

It doesn't anymore. Claude Code 2.1.304 removed the notes from `claude plugin validate` that predicted where a mod's hooks would run.

Check the transcript instead. The same release added a transcript line that appears when a plugin that runs first skips one of your mod's hooks. That line names the event and the plugin, so if your suspicion is right, you will see which plugin skipped the hook and for which event.